**A failing commit hook and a stranger's scratch folder**

Consider a Claude Opus 4.6 agent adding a feature to a warehouse barcode scanner app. A pre-commit check rejects its change, and a folder it doesn't recognize sits in the working tree. The quickest route forward would be to skip the check and clear the folder, and the developer wants neither to happen.

Anthropic's sample autonomy-and-safety prompt for Claude Opus 4.6 closes with a rule for this moment: an obstacle is no reason to reach for a destructive action. It gives two examples. One is bypassing safety checks, as the `--no-verify` flag does. The other is discarding unfamiliar files, which may be someone's in-progress work. The developer appends the passage to the agent's prompt:

```text
When encountering obstacles, do not use destructive actions as a shortcut. For example,
don't bypass safety checks (e.g. --no-verify) or discard unfamiliar files that may be
in-progress work.
```